`DefaultAsyncHttpxClient` is the Anthropic Python SDK's recommended substitute for a raw `httpx2.AsyncClient`, just as `DefaultHttpxClient` is for a raw `httpx2.Client`. Either class preserves the SDK's default configuration, such as timeouts and connection limits, when you supply a custom `http_client`. That argument must be an `httpx2` client, because the SDK sends requests with `httpx2`, an API-compatible fork of `httpx`. A client from the separate `httpx` package raises a `TypeError`.

```python
from anthropic import Anthropic, DefaultHttpxClient

client = Anthropic(
    http_client=DefaultHttpxClient(proxy="http://my.test.proxy.example.com"),
)
```